An accessibility consultant is wiring `claude-opus-5` to a browser so it can inspect button sizes on museum ticketing pages. She plans a helper that formats a sentence after each page load and another that packs captured images into message content.

Neither helper is needed with the browser toolset in the Claude Python and TypeScript SDKs (beta), where her driver subclasses `BetaAbstractBrowserToolset20260801` and returns typed results. The `screenshot` and `zoom` members return a `BetaScreenshotResult`, and the SDK presents it to Claude as one image block. The `navigate` member returns a `BetaBrowserNavigateResult`, which Claude reads in this form:

```
Navigated to {url} — {title} (HTTP {status})
```

So the URL, page title and HTTP status reach Claude from the returned object, with the SDK doing the wording. As with any successful call, a `browser_state` block describing the tabs ends the result.